A site reliability engineer at an online language school is writing a runbook step for marking a learner's account as suspended. The school uses Claude on Google Cloud (Anthropic managed), so he needs the right address and a way to authenticate with the `gcloud` tool.

Each learner has a user profile, Claude's record of an entity that a platform serves through the API. The beta Update User Profile endpoint edits it. On Google Cloud (Anthropic managed), the URL starts at `claude.googleapis.com`, includes the project, and ends with the profile's `uprof_...` ID. The bearer token comes from `gcloud auth application-default print-access-token`:

```bash
curl https://claude.googleapis.com/v1/projects/$ANTHROPIC_GOOGLE_CLOUD_PROJECT/locations/global/claudeOrganization/invoke/v1/user_profiles/$USER_PROFILE_ID \
    -H 'Content-Type: application/json' \
    -H 'anthropic-version: 2026-10-21' \
    -H "Authorization: Bearer $(gcloud auth application-default print-access-token)" \
    -d '{"external_user_details": {"account_status": "suspended"}}'
```

Fields absent from the body keep their stored values.